Chloe manages a team's token spending and notices that a junior developer's Claude Code answers run long, full of `Insight` blocks. She wants to know which setting affects the token count.

The developer picked an output style, a set of instructions that shapes every response in a session. Styles affect tokens on both sides. A style's instructions add input tokens, though prompt caching reduces that cost after the first request in a session. On the output side, the built-in Explanatory and Learning styles produce longer responses than Default by design, which increases output tokens.

If the explanations help him learn the codebase, the extra length is the intended behavior. If they aren't needed, he can run `/config` and choose another entry under **Output style**. Default adds no style instructions, and Concise fits when Default responses are longer than wanted.